`Content-Type`, `x-api-key`, `anthropic-version` and `anthropic-beta` are the four headers that a raw HTTP request to the Claude Managed Agents API sends. The content type is JSON, the key comes from the `ANTHROPIC_API_KEY` environment variable, the version is `2026-10-21`, and the beta header names the Managed Agents beta. As curl flags they read:

```bash
-H "Content-Type: application/json"
-H "x-api-key: $ANTHROPIC_API_KEY"
-H "anthropic-version: 2026-10-21"
-H "anthropic-beta: managed-agents-2026-04-01"
```